A wholesale bakery's ordering agent suddenly started suggesting rye flour for every loaf. The developer guesses that one earlier run wrote something odd into the agent's long-term notes, and she wants to see what that run changed.

The **Resources** tab covers this. It is part of the Inspector side panel (toggled with `d`) in the Console session viewer for Claude Managed Agents, which Developers and Admins, and no other roles, open from **Managed Agents** -> **Sessions**. For the selected session it lists:

- memory stores, with the memory changes made per session
- mounted files
- repos
- files in `/mnt/session/outputs`
- skills under `/workspace/skills`

She opens the suspect session and reads its memory changes. If nothing there explains the rye, the same tab shows which files and skills that run had mounted.